`ask` and `deny` are two `evaluated_permission` values that change how an application treats an `agent.custom_tool_use` event in Claude Managed Agents. That event is the agent's request for the application to run a custom tool. With `ask`, the call has to be confirmed first, and the tool runs only after that confirmation. With `deny`, the application neither runs the tool nor answers the call. PHP handlers should read this field before doing anything else with the event.